"Inspect all connections" is the choice under which a TLS-intercepting forward proxy sees the most of a Claude Enterprise MCP tunnel. Beyond the setup token, the forward proxy can read the connect token and your tunnel hostnames. Anyone holding both tokens can impersonate the stack's proxy, `mcp-proxy`. For that reason, revoke the setup token once setup is finished.